Michael Truell, co-founder and CEO of the AI-native coding platform Cursor, singled out Anthropic's commitment to principles when describing the relationship between the two companies. On Anthropic's Problem Solvers page he is quoted as saying: "One of the things we really appreciated about Anthropic is how committed the company is to principles. It extends to how you serve customers."